Two old habits live in the code of a greeting-card generator. The developer writes the opening words of Claude's reply herself so that every verse starts the same way, and she adjusts the randomness settings to get livelier rhymes. Both worked on the model she used before. Pointed at Claude Sonnet 5.6, the same request returns a 400 error.

Writing the start of the model's answer is called prefill, and the randomness settings are sampling parameters. Each is among the settings that can return a 400 error on Claude Sonnet 5.6 (`claude-sonnet-5-6`), so either habit could be behind the failure, and removing only one may not clear it.

The "Request requirements" section of the model's migration guide covers such settings: https://platform.claude.com/docs/en/models/sonnet-5-6/migration-guide#request-requirements. To survey the rest of her project before changing anything, she can also give Claude this prompt:

```text
/claude-api list what breaks moving to claude-sonnet-5-6. Don’t edit code.
```